**Recipe: iterating on a smaller case set when a Claude eval is too expensive to run in full**

Use this when an eval hill-climb (rounds of changing a Claude-powered app and rerunning a fixed eval) costs more than its owner wants to spend. A *rep* is one repetition of a case, and the *baseline* is the run on the unchanged app.

1. **Consider the simpler savings too.** Planning fewer rounds, lowering reps or switching to a cheaper judge model all reduce spend while keeping every case. Trimming is one option among these, and the budget owner picks.
2. **Rank the cases.** From the baseline run, compute each case's variance across its reps and sort from highest to lowest.
3. **Keep the top K.** These are the discriminating cases that the rounds will use.
4. **Hold the set steady.** Whichever saving was chosen, the default is that each round runs the same cases. Quietly dropping more of them midway to stay under budget is not allowed.
5. **Confirm on everything.** When the loop ends, run the full set twice over: on the baseline and on the winning version.

**Filling in the rest of the plan.** Besides the eval passes, budget a rough allowance for the analysis turns in each round, where failures are read and the next change is chosen. That line is typically minor compared with the eval runs. For the schedule, do not estimate how long a pass takes. Time a real end-to-end run and scale that measurement.